`/legal-builder-hub:skill-installer` installs a community skill from a registry into the user's environment. It is part of the legal-builder-hub plugin in Anthropic's anthropics/claude-for-legal repository. The plugin's cold-start interview describes the installed skill as "license-gated and allowlist-checked before it runs." The allowlist is the admin-controlled file `allowlist.yaml`, which covers registries, publishers and MCP connectors.

```
/legal-builder-hub:skill-installer
```